**Q: What difference does Vibecode's CEO say Claude Managed Agents makes to setting up agent infrastructure?**

Ansh Nanda, CEO and co-founder of the mobile app-building platform Vibecode, described a before and after in Anthropic's case study. "Before Claude Managed Agents, users would have to manually run LLMs in sandboxes, manage their lifecycle, equip them with appropriate tools, and oversee their execution — a process that could take weeks or months to set up," he said. LLMs are large language models. He continued: "Now, with a few lines of code, users can spin up that same infrastructure at least 10x quicker than before." Nanda expects this shift to drive a new wave of AI-native applications, built by developers and vibe coders alike.